**Catching prompt problems before users do**

Problems with a prompt can surface while a Claude API application is still being developed, or later, when users run into them. Finding them at the earlier stage has a price, since the developer must put in extra time and set up testing infrastructure at the start. The return is a finished application that is more reliable and more robust. This is the tradeoff of scoring prompts with a prompt evaluation pipeline.